**Q: MuleSoft plugin for Claude: main features?**

The MuleSoft listing in the Claude marketplace names four key features of the MuleSoft MCP (Model Context Protocol) server: Scan, Discover, Govern and Monitor. As the listing describes them, Scan surfaces services automatically without manual cataloging, and Discover offers search and browsing of APIs, agents, MCP servers and LLMs in one place. Govern applies and enforces policies across the full landscape, while Monitor tracks traffic, cost and performance for every service in a consolidated view.